**Q: I'm new to this and curious about the mechanics. How does Tim B. at HubSpot turn a video into a written walkthrough with Claude Cowork?**

Tim B., HubSpot's Principal AI Technical Specialist, uses a short flow for the AI enablement hub he built for the blog team. He records a Loom video and pastes in the transcript. A skill he built then converts the transcript into a formatted walkthrough and links the video automatically. All of his reference context lived in a local folder that Claude Cowork could reach directly, which he said meant "No upload loops, no re-establishing context." According to him, updates to the hub now take as long as it takes to record a Loom.